`icon`, `documentationUrl`, `supportUrl`, `privacyPolicyUrl`, and `termsOfServiceUrl` are the directory listing fields of a Claude Code plugin's `plugin.json`. When you submit the plugin, Anthropic's directory reads them to build its listing. Claude Code ignores all five when it loads the plugin. Give `icon` the path of an image file inside the plugin, and give each of the other four an `https://` URL.

```json
{
  "name": "deploy-tools",
  "icon": "./logo.png",
  "documentationUrl": "https://example.com/docs/deploy-tools"
}
```